A PNG picture or a WAV recording produced by a tool reaches the client as base64-encoded data in version 2026-07-28 of the Model Context Protocol (MCP). The server writes the encoded string into `data` and pairs it with a `mimeType`, for example `image/png` or `audio/wav`. With `"type": "image"` the object is an image content item, and with `"type": "audio"` it is an audio content item.

```json
{
  "content": [
    { "type": "image", "data": "base64-encoded-data", "mimeType": "image/png" },
    { "type": "audio", "data": "base64-encoded-audio-data", "mimeType": "audio/wav" }
  ]
}
```